**The (+) button in the Claude chat**

The (+) button in the Claude chat uploads files to the conversation. A user who wants Claude to analyze vendor proposals clicks it and adds the documents. Dragging the files directly into the conversation is the other way to provide them. Once the proposals are in the chat by either route, Claude can use them to compare terms and carry out its analysis.